First session, business plan, monthly close, scenarios and cash, and review and fix are the names of five skills that run on top of a hosted MCP server, the Layerz MCP server. Together they make up the skill set of one Claude marketplace plugin for agent-built financial models such as budgets and cash flow plans. That plugin is Layerz: Financial Models.